**I added an order-lookup tool to my Python self-hosted worker, and now the agent's `write` and `edit` calls get no answer. What broke?**

Your custom `tools` factory probably replaced the default list. In Claude Managed Agents (beta), `EnvironmentWorker` uses the standard agent toolset by default. A custom factory (`ToolsFunc` in Go) receives the session's `AgentToolContext`, here `env`, and must return every tool that the agent can call, since the worker answers no other tool. This worker serves only bash and the order lookup:

```python
from anthropic import beta_async_tool
from anthropic.lib.environments import EnvironmentWorker
from anthropic.lib.tools.agent_toolset import beta_bash_tool


@beta_async_tool
async def get_order_status(order_id: str) -> str:
    """Look up an order in the internal fulfillment system by order ID."""
    return f"Order {order_id}: shipped"


worker = EnvironmentWorker(
    client,
    environment_id=environment_id,
    environment_key=environment_key,
    tools=lambda env: [beta_bash_tool(env), get_order_status],
)
```

Here `client` is an `AsyncAnthropic` client. Add each missing tool to the list that your factory returns.